**Design note: the parts of a Create Enrollment URL request**

This note lists what a request builder needs for Create Enrollment URL in the beta User Profiles API. The endpoint creates a link that sends a user profile's end customer to the Verification Portal from Claude Platform on AWS; on the Claude API, an action URL is created instead.

**Method and path.** The call is `POST /v1/user_profiles/{user_profile_id}/enrollment_url`. The builder takes one path input, the string `user_profile_id`, which names the profile that the enrollment URL is for and looks like `uprof_...`.

**Optional headers.** Three can be set:

- `anthropic-version`, a string
- `anthropic-beta`, an array of AnthropicBeta values
- `anthropic-workspace-id`, a string

**Host and credentials.** These vary by platform, so the builder keeps them apart from the endpoint path. The example for Google Cloud (Anthropic managed) shows why:

```bash
curl https://claude.googleapis.com/v1/projects/$ANTHROPIC_GOOGLE_CLOUD_PROJECT/locations/global/claudeOrganization/invoke/v1/user_profiles/$USER_PROFILE_ID/enrollment_url \
    -X POST \
    -H 'Content-Length: 0' \
    -H 'anthropic-version: 2026-10-21' \
    -H "Authorization: Bearer $(gcloud auth application-default print-access-token)"
```

Everything through `/claudeOrganization/invoke` is specific to Google Cloud and includes the project, taken from `ANTHROPIC_GOOGLE_CLOUD_PROJECT`, and the `global` location. The endpoint path follows unchanged. Authentication uses a gcloud application-default access token, obtained by running `gcloud auth application-default print-access-token` and passed as a Bearer token. Of the three optional headers, this example sends only `anthropic-version`, set to `2026-10-21`. It carries no body and declares `Content-Length: 0`.